**Download File on Microsoft Foundry**

Microsoft Foundry exposes Download File, from Claude's beta Files API, under the Foundry resource's host at `services.ai.azure.com`, with `/anthropic` placed before `/v1/files/$FILE_ID/content`. The key is sent in a header named `api-key`. `$ANTHROPIC_FOUNDRY_RESOURCE` holds the resource and `$ANTHROPIC_FOUNDRY_API_KEY` holds the key.

```bash
curl https://$ANTHROPIC_FOUNDRY_RESOURCE.services.ai.azure.com/anthropic/v1/files/$FILE_ID/content \
    -H 'anthropic-version: 2026-10-21' \
    -H "api-key: $ANTHROPIC_FOUNDRY_API_KEY"
```